Claude Code's cloud sessions are Anthropic-managed by default, but some have to run inside an organization's own network. On Team and Enterprise plans, an organization can deploy runners so that Claude runs on its own infrastructure. A person then starts a cloud session and selects the organization's environment. The name for this arrangement is self-hosted environments.